**Bumped `max_tokens` way up for Claude Sonnet 5.6. Is there a point where I have to stream?**

Yes: once the limit exceeds 21,333, the SDK requires you to stream the response. This comes up during migration because Claude Sonnet 5.6 can't have thinking turned off, and thinking uses output tokens. For Messages API code that used to run without thinking, the recommended increase at `low` effort is about 16,000 tokens for coding, agents, and documents. Add that to your existing value and compare the sum with 21,333. Going from 4096 to 20000 stays below the threshold. A starting limit of 8,000 becomes about 24,000, which is above it, so that call needs streaming.